**Q: If I pick "Anthropic managed" in the Claude Console to get a workspace off our own bucket, does anything else change?**

**A:** Yes, two things. By default, the **Anthropic managed** card turns Anthropic Human Review back on. The workspace also leaves Enterprise Frontier Safeguards (EFS, in beta), because it no longer sends Sealed Safety Data to your customer-owned bucket.

The action itself happens on the workspace's **Data retention** page in the Claude Console: select a card other than **Enterprise Frontier Safeguards**, then save. **Anthropic managed** is one such card. Repeat this for each workspace that uses the bucket. Respond to the workspace's open Safety Cases and wait until they close before you make the change, and keep the bucket and Anthropic's access to it afterward while it shows as **Draining**.